A scheduled task that fires every few minutes, or a function that serves each incoming request, should reuse one existing agent in Claude Managed Agents. What it needs at that moment is a saved agent ID, read from config, an environment variable or a database, to pass when creating a session. Producing that ID is a job done once, ahead of time. Code that produces it inside the repeating function has misplaced `agents.create()`, and it accumulates orphaned agents while paying create latency on every tick or request.